**A stale `sha256` in Claude for M365**

The `sha256` on a skill entry in a bootstrap `skills` array is the file's SHA-256 hash, and it must be updated whenever the file changes. In Claude for M365 (the Claude Office add-ins on third-party platform deployments), if an admin changes or removes the file and leaves the hash as it was, panes that already hold the skill don't notice. Each keeps the copy that matched the hash and sends no warning log record until the pane loads again.